Before a rollout at an architecture practice, the systems lead has three questions from her team. How quickly does access end when someone leaves? Can labeled documents be kept away from Claude? Can approval be locked for particular tools?

Each question maps to an optional field in the `managedMcpServers` entry of the local Microsoft 365 connector, the on-device Microsoft Graph server in Claude Desktop on 3P:

- `continuousAccessEvaluation` sets how long the connector's Microsoft Graph tokens live and how fast they can be revoked. It is `enabled` by default, or `disabled`. It requires Claude Desktop 1.49585.0 or later, and earlier versions ignore it and request standard one-hour tokens.
- `sensitivityLabels` names the Microsoft Purview sensitivity labels that the connector blocks.
- `toolPolicy` holds per-tool approval locks, the same as for any managed server.

All three can be left out, because only `name`, `server`, `clientId`, and `tenantId` are required.